Permission is requested on each occasion that Claude uses one person's tools or replies in that person's place, so an earlier approval does not stop Claude from asking again. Claude acts on someone's behalf in this way when it makes sense to do so. This behavior is part of Claude Tag, which puts Claude in workspace channels such as Slack's for Team and Enterprise accounts.